**Q: How do I remove a completion badge from my Claude Academy profile? I've looked for a delete button and found nothing.**

There isn't one yet; learners can't delete a Claude Academy completion badge on their own. Send a message through the support messenger in the corner of the Academy page, and support will delete it for you.

Consider two consequences first. The deletion is permanent, and the badge's shared link stops working for anyone who has it. Your course progress isn't touched, though, so you can claim a fresh badge for the same course later. That badge comes with a new link, and the old one stays dead.